**How much financial crime actually gets caught, and how many fraud agents can one person realistically watch over?**

Very little was being caught, by Anthropic's account. Its October 30, 2025 article "Building AI agents for financial services" stated that financial institutions caught only about 2% of global financial crime at the time. Anthropic argued that AI agents help because they spot patterns human analysts may miss due to sheer volume, monitoring millions of transactions in real time around the clock. On supervision, the article cited McKinsey's finding that a single team member can effectively supervise more than 20 AI agents in financial crime-detection workflows.